Carlos leads a two-person team at a bike rental shop's back office, and he is about to review a browser test that Claude wrote. He wants a few fixed rules to check it against: how it opens the browser, how it is structured and how it ends.

The webapp-testing skill in Anthropic's anthropics/skills repository, a Playwright toolkit for local web applications, gives Claude three such rules. Chromium is always launched in headless mode, meaning without a visible window. Synchronous scripts use `sync_playwright()`. The browser is always closed when the work is done. All three appear in this outline:

```python
from playwright.sync_api import sync_playwright

with sync_playwright() as p:
    browser = p.chromium.launch(headless=True)
    page = browser.new_page()
    # ... your automation logic
    browser.close()
```

Carlos can look for `headless=True` in the launch call, `sync_playwright()` in the `with` line and `browser.close()` at the end.